Full history and compaction summaries are the subjects of two steps that belong in every Messages API migration to Claude Opus 5.6. When a conversation changes models partway through, keep sending the full history. If your application uses compaction, leave room for long summaries. Neither step is tied to a particular starting model, so both apply from Claude Opus 5.5, earlier Opus models, and Claude Sonnet 5, 5.5, or 5.6.